**`AgentInfo` (TypeScript Agent SDK)**

`AgentInfo` is a type in the TypeScript Agent SDK, the `@anthropic-ai/claude-agent-sdk` package. It describes one available subagent that can be invoked through the Agent tool.

```typescript
type AgentInfo = {
  name: string;
  description: string;
  model?: string;
};
```

The two required fields are `name` and `description`. `name` is the agent type identifier, such as `"Explore"` or `"general-purpose"`. `description` explains when to use that agent. The third field, `model`, is optional.